Helga, a platform engineer, sees Claude Code waiting before it tries a failed turn again. Her network is already back and she doesn't want to wait. In general she would rather restart failed turns herself.

The wait belongs to the `/goal` command, which keeps Claude working toward a completion condition. In an interactive session on Claude Code v2.1.269 or later, a goal retries or pauses after a failure that doesn't clear it. In either state, sending a message at any time starts the next turn immediately.

To turn automatic retries off, Helga sets `CLAUDE_CODE_GOAL_CHECKIN_MINUTES` to `0`. This has a side effect: it also turns check-ins off. Check-ins are how Claude Code asks Claude to review background work, such as a subagent or background shell command, that has kept the goal waiting.